**Captions for cyclists, not a stream of deliberation**

A bike-touring app plans routes with Claude Fable 5.1, calling elevation and weather tools. Riders should see what is being checked, but with `display: "summarized"` the developer can't separate short status notes from reasoning, because nothing marks the difference.

Progress updates, in beta on the Claude API, fit here. They are short notes that Claude writes between tool calls, and an app can show them while reasoning stays hidden. Set `display: "updates"` and send the `thinking-display-updates-2026-08-18` beta; then every `thinking` block with text is an update:

```json
{
  "type": "thinking",
  "thinking": "The pass climbs 900 m. Checking Saturday's wind.",
  "signature": "Es8CCkYICxIM..."
}
```

An update block can be empty, so render nothing for it. Without the beta, `"updates"` returns a 400 `invalid_request_error`. On Claude Sonnet 5.5, `type: "between_tools"` gives the same result with no beta.